**Q: We keep a hand-written table that maps Claude Agent SDK for TypeScript versions to Claude Code CLI versions. Surely a script can look this up instead?**

A script can. Version 0.2.6 of the Claude Agent SDK for TypeScript added a `claudeCodeVersion` field to the SDK's `package.json`, specifically so that the compatible Claude Code CLI version could be determined programmatically. Have your script read the `package.json` of the installed SDK package and take the value of `claudeCodeVersion`.

The field belongs to the SDK's own `package.json`, so don't look for it in your application's file. Releases before 0.2.6 lack the field, which means your table is still the fallback for any project pinned to one of those.